**Q: I've used spaced repetition for years. Am I right that if I tell Claude "quiz me" with the Studytote plugin installed, it goes through my saved cards that are due?**

Yes, that matches how the skill is described. The Studytote plugin includes a skill named flashcard-review, which runs a spaced-repetition review of the student's saved flashcards that are due. Its listing gives "quiz me", "review my flashcards" and "test me on my cards" as the kinds of request it is meant for. Two conditions define what gets reviewed: the cards are ones you have saved, and they are the ones currently due. The flashcard-review skill is one of five study-coaching skills that Studytote adds to Claude.